Marisol had just joined a small logistics company as its only backend developer. The company's data lived on PlanetScale, and she wanted Claude to see the real databases instead of working from table definitions she pasted in by hand.

The PlanetScale plugin in the Claude marketplace is built for this. It provides an MCP server, the connector through which Claude reaches an outside service. The server is hosted, and it is authenticated. Through it, Claude connects directly to a user's PlanetScale organizations, databases, branches, schema and Insights data. Insights is the PlanetScale feature that the plugin uses to surface slow queries.

Marisol installs the plugin and then asks in natural language. One of the listing's own example prompts is a sensible first test of the connection: "List all databases in my PlanetScale organization".